`CLAUDE_CODE_NO_FLICKER` enables fullscreen rendering in Claude Code when it is set to `1`. Fullscreen rendering is a research preview that reduces flicker and keeps memory flat in long conversations. This environment variable overrides the `tui` setting. The command `/tui fullscreen` offers another way to switch to the same rendering mode.

```bash
export CLAUDE_CODE_NO_FLICKER="1"
claude
```